**Q: I keep hearing that smarter Claude models use fewer tokens per task. Is there a standard discount I can plug into my cost model?**

There is no standard figure. The direction has been measured: smarter Claude model tiers spend fewer tokens per task. The size of that saving, called the token economy, depends on the workload's regime and on which pair of models you compare.

The economies measured so far are also single-draw readings, so treat them as direction rather than magnitude. In a cost search across model tiers and effort levels, use such evidence when deciding whether a pricier tier deserves a trial. If measured or reported evidence suggests the tier closes the price gap in your regime, keep it in the search and measure its real cost on your own eval.